Two engineers at a game studio disagree about how to load Claude organization events into their data warehouse. One wants to fetch by time range; the other wants to resume from a bookmark. They worry that the choice will force different table schemas.

The Compliance API's Activity Feed supports both approaches. Window polling runs periodically and bounds each query with `created_at.gte` and `created_at.lt`. Cursor-driven incremental reads save a cursor, a position marker taken from one response, and pass it on the next request.

The schema worry is unfounded, because both patterns return identical `Activity` objects. What differs is the state that the client persists between calls. The studio can therefore define its warehouse table once and argue only about operations: whether it prefers stateless workers on a schedule, or has durable storage for a cursor between runs.